A team running a website-accessibility auditor copied two helper scripts into their container image and made them executable, yet nothing changed: the container still launched the worker directly. They use a self-hosted Claude Managed Agents server with a custom sandbox image.

Installing the scripts isn't enough, because they have to run before the worker starts. `cma-with-repositories` clones one session's repositories, and `cma-with-egress` points the session's tools at the egress gateway, if the server runs one. Both go in front of the worker's command:

```text
cma-with-egress cma-with-repositories ant beta:worker run ...
```

There is one exception. If the image runs `kubernetes/sandbox/worker.sh` from the release archive, the team leaves the command alone, because that script already starts the worker with both helpers in front. Their image launches `ant beta:worker run` itself, so they add the prefix.